**Starting small with prompt testing**

You can begin measuring prompts for Claude with a simple setup and scale up later, layering in more sophisticated evaluation criteria when you need them. What makes that possible is knowing the core process: draft a prompt, build a dataset, run it through Claude, grade the responses, then revise and repeat. Both open source and paid tools are available, and there are many ways to arrange the pieces. The Claude with Amazon Bedrock course on Claude Academy calls this process a prompt evaluation workflow.